# Design note: displaying Claude Compliance API settings without overstating them

This note covers an internal page that renders the response of `GET /v1/compliance/organizations/{organization_id}/settings`, the endpoint that reports an organization's enforced settings.

## Lay out rows by organization type

HIPAA compliance and Access Transparency are in every response, so they get fixed rows. For a Claude Console organization, add `api_zero_data_retention_enabled`. The flag `api_workbench_feedback_collection_enabled` also concerns Claude Console: it tells whether members can rate Workbench responses and share the feedback with Anthropic. For a Claude Enterprise organization, add rows for Claude Code zero data retention, customer-managed encryption keys (CMEK), US-only inference, the HIPAA configuration for Claude Code and Cowork, and `hipaa_full_configuration_enabled`, the unified HIPAA configuration.

## Attach a caption where a bare value misleads

| Setting | What it reports | Caption |
|---|---|---|
| `access_transparency_enabled` | Access Transparency for the whole organization | If false, it may still be on for individual workspaces. |
| `api_zero_data_retention_enabled` | Whether Anthropic has turned on zero data retention for the Claude Console organization | It might not apply to workspaces with their own retention setting. |
| `artifact_publishing_enabled` | Whether members can create, edit and share artifacts | If false, some existing artifacts and links still work. |
| `artifact_external_sharing_enabled` | Whether members can share artifacts by public link | If false, an admin can still allow a public link for a single artifact. |

A flag such as `analytics_api_enabled`, which says whether the Analytics API is on, can be rendered as a plain on or off.